**Q: I work in our law school's IT office. I assumed every Claude account handles data the same way, so it shouldn't matter which one the clinic uses for Claude for Law School Clinics. True?**

No. The plugin's README says Team, Enterprise, Work, Education and individual accounts have different guarantees about retention, training use and subprocessor handling, and it tells clinics to confirm what applies to their account before working on real client matters. It also tells them to settle how privileged and confidential material will be handled: what gets pasted into sessions, where outputs are stored, who has access, how long material is retained and how student turnover affects access. The clinic confirms these points with its supervising attorney and the IT / ethics office.